**Our backend already calls the Claude API, and I've been told to switch it to Claude Opus 5.6 this sprint. Where does Anthropic spell out which parts of my code need editing?**

Use the Claude Opus 5.6 migration guide, at platform.claude.com/docs/en/models/opus-5-6/migration-guide. Its subject is what to change in your code when an application moves to Claude Opus 5.6.

Prompts are a separate matter, handled in the guide called "Prompting Claude Opus 5.6". For applications that call the API directly, its advice is to keep the prompts you run on Claude Opus 5.5 and change them only where you see a behavior it describes. If your prompts were written for an earlier model, read "Prompting Claude Opus 5.5" first.